**I used the identity's `clientId` for both the Kubernetes annotation and the `oid` match in my Anthropic rule. One ID everywhere, correct?**

Only the annotation is right. With Entra Workload Identity on Azure Kubernetes Service (AKS), the user-assigned managed identity has two IDs with separate jobs:

```bash
az identity create \
  --resource-group <RESOURCE_GROUP> \
  --name claude-inference-identity \
  --location <LOCATION>

IDENTITY_CLIENT_ID=$(az identity show \
  --resource-group <RESOURCE_GROUP> \
  --name claude-inference-identity \
  --query clientId -o tsv)

IDENTITY_OBJECT_ID=$(az identity show \
  --resource-group <RESOURCE_GROUP> \
  --name claude-inference-identity \
  --query principalId -o tsv)
```

The `clientId` belongs in the Kubernetes service account annotation, and the webhook injects it into the pod as `AZURE_CLIENT_ID`. The `principalId`, shown as the Object (principal) ID, is what appears in the Entra token's `oid` claim. Put that second value in the federation rule that lets the pod exchange its token for Claude API access.